**Can't find where to set the app's workspace?**

If a Linked billing app's **Client authentication** tab in the Claude Console offers no workspace setting, save an operator service account first; the setting shows up beneath it only after that. Pick a workspace that is unarchived and counts the service account among its members. The organization's built-in **Default** workspace is always selectable, as all service accounts belong to it. In this Claude Platform beta, the setting's label is **Default workspace for platform auth mode OAuth tokens**.